Pair programming tolerates an assistant that pauses often, because a person is there to say "continue" or "go ahead." An unattended job gains nothing from such pauses, and they waste the model's capacity for long-horizon work. The pauses look like a closing "Shall I apply this?" about a step that was already requested, or a "Next, I'll …" that announces work in place of doing it. Claude Fable 5.1 sometimes ends turns this way when its prompt has no nudge to finish the task.